# Reviewer's Checklist for a SOX Control Test

The audit-support skill in Anthropic's finance plugin sets documentation and evidence standards for SOX 404 tests of internal controls over financial reporting. It does not provide audit or legal advice, and it expects qualified financial professionals to review every workpaper, the document that records a control test. This checklist restates its standards from the reviewer's side.

**Structure.** Confirm that all five parts are present: control identification, test design, test execution, conclusion and sign-off. The sign-off needs the tester's name and date as well as the reviewer's.

**Execution record.** Look for a description of the population and its size, the details of how the sample was selected, a pass or fail result for each item with the evidence examined, and a full description of each exception.

**Evidence to accept as sufficient:**
- System audit logs that show who performed the action and when
- Email approvals with a date and an identifiable approver
- Approval documents that are signed or initialed
- Screenshots of system-enforced controls
- Re-performed calculations whose results match
- Observation notes that give the date, location and observer

**Evidence to treat as insufficient:**
- A note reading "Per discussion with [name]" with no corroborating documentation
- A verbal confirmation standing alone, since it must be corroborated
- A document that has no date
- A generic system report that lacks date/time stamps
- Anything that does not identify the performer or approver

**Conclusion.** Check that the overall assessment is one of four outcomes: effective, deficiency, significant deficiency or material weakness. The workpaper should also explain the basis for that outcome, assess the impact of any exceptions, and mention the compensating controls considered, where applicable.